An edtech team has its own agent server up and wants the agent to run test suites against student coding submissions. One developer begins sketching a custom daemon that would fetch pending commands, execute them, and report back.

Self-hosted Claude Managed Agents already defines that role: the worker. A worker is a program that takes work from the server (`cma-server`) and runs the agent's shell and file tools in your sandboxes, the containers, VMs, or other isolated workspaces that you host. Workers poll the server for their work.

There are two forms to choose from. One is an `ant beta:worker` command from the `ant` CLI, and the other is an SDK worker. The team needs workers for this job, because the server never runs shell or file tools itself. The test suites execute wherever the workers' sandboxes are.